To test designed binder sequences, each one is predicted again together with the target as a two-chain complex, by two or three predictors with different views of the problem. Candidates for the job are Chai-1, Boltz-2, Protenix, ESMFold2 and AlphaFold2-multimer via ColabFold, depending on what is installed, and a further predictor stays unused until the final pass in step 6. Each predictor handles a batch in a single run and stores its output in `predictions/<predictor>/<batch>/`. Binder-gauntlet (anthropics/life-sciences) calls this step 3, complex re-prediction.